A Sonnet or Haiku model can't act as the advisor in a Messages API request to Claude Opus 5.6, and neither can an Opus model older than Claude Opus 5, because the API rejects all of them. Picking a supported one has a side effect: its advice arrives encrypted. Projects moving from Claude Sonnet 5 or from Claude Opus 4.6, 4.7 or 4.8 need to revise whatever logic consumes that text. Both points concern the advisor tool, which is in beta.